When a desktop, CLI, or mobile app belongs to a confidential client, the client assertion (a short-lived JWT from your identity provider) isn't available inside the app. It therefore can't make a pushed authorization request and places the request values in the authorization URL. The rest of the on-device flow for the Sign in with Claude beta applies to any waiting app: generate and keep `state`, `nonce`, and the code verifier locally, launch a browser at the authorization URL, accept the callback in the app, and verify both `state` and `iss` there.